Rohlik Group's annualized savings from Duvo's Claude-based agents grew to €2.8M+ across three months, according to Anthropic's case study. The savings came from processes that had never been systematically run. Referring to the initial result of €1.45M in annualized savings in the first week, Olin Novák, CRO at Rohlik Group, said: "That was one process. We're now running dozens."